**So the authentication and meeting objects in the Zoom Windows Meeting SDK come from standalone functions instead of getters on another object, correct?**

Correct. The Zoom plugin's architecture guide, in Anthropic's knowledge-work-plugins repository, describes two top-level singleton services, and both are created through global functions. `CreateAuthService` produces an `IAuthService`, which handles JWT and user login. `CreateMeetingService` produces an `IMeetingService`, which handles joining and leaving meetings and gives access to features. Each function takes the address of a pointer:

```cpp
IAuthService* authService;
CreateAuthService(&authService);

IMeetingService* meetingService;
CreateMeetingService(&meetingService);
```

The feature controllers, by contrast, are reached through getters on the meeting service.